# Worked Example: The Assertions in an MCP Server Self-Check

The mcp-builder skill's Node/TypeScript guide for v2 of the MCP (Model Context Protocol) TypeScript SDK, in Anthropic's anthropics/skills repository, includes a self-check script for a server with two tools. In the excerpts below, `client` is a `Client` from `@modelcontextprotocol/client` that is already connected to the server, and `assert` is the strict export of `node:assert`.

The first check confirms that the server lists exactly the expected tools:

```typescript
const { tools } = await client.listTools();
assert.deepEqual(tools.map(tool => tool.name).sort(), ["example_get_user", "example_search_users"]);
```

Next comes a call with realistic arguments, which the guide says to make on read-only tools. The script asserts that the result is not an error and then looks inside `structuredContent`:

```typescript
const search = await client.callTool({
  name: "example_search_users",
  arguments: { query: "john", limit: 5, response_format: "json" }
});
assert.ok(!search.isError, `search failed: ${JSON.stringify(search.content)}`);
const page = search.structuredContent as { users: { id: string }[]; total: number };
assert.ok(Array.isArray(page.users), "search should return a users array");
```

One invalid input must also be rejected. Invalid arguments have to come back as a tool error that the model can read, so the script expects `isError` to equal `true`. Here the bad input is a one-character query, and the client is closed afterward:

```typescript
const invalid = await client.callTool({ name: "example_search_users", arguments: { query: "j" } });
assert.equal(invalid.isError, true, "a one-character query should be rejected");

await client.close();
```

To explore the built server by hand, run `npx @modelcontextprotocol/inspector node dist/index.js`, which opens the MCP Inspector's interactive UI. Further test patterns, among them in-process tests that need no subprocess, are documented at `https://ts.sdk.modelcontextprotocol.io/v2/testing.md`.